**Worked example: a tenant administrator steps into one organization in Claude for Government**

Dana is a tenant administrator for an agency whose Claude for Government tenant contains two organizations, Research and Field Operations. Because she oversees more than one organization, her usual workplace is tenant administration. Today a Field Operations analyst needs a different seat tier, the setting that decides which models a member can use and how much. That task belongs in the organization admin portal, which handles the people, seats and settings of a single organization.

Tenant administrators may open this portal for any organization in their tenant, so Dana opens it herself. Her tenant has more than one organization, which means an organization switcher is displayed at the top of the admin view. She selects Field Operations.

From this point she is acting as Field Operations, and every change she makes applies to that organization. She finds the analyst on the **Users** page and changes the seat tier. The analyst's very next request runs under the new tier. A spend limit update or a rate limit reset would have reached the analyst just as quickly, as most changes in this portal are immediate.

When the Field Operations owner later asks who made the change, the audit trail has the answer. It records Dana's own identity as the actor, even though she was acting as the organization.

To leave, Dana scrolls to the page footer. It offers **Switch to user view**, which leads to the user view, and also **Switch to tenant view**, which is shown only because she is a tenant administrator. She chooses the second link.